**Q: I have both the audio and participants headers from the Zoom Windows SDK in my file, so their order shouldn't matter for the `AudioType` error, should it?**

It does matter. The Zoom plugin for Claude, in its Windows build-errors guide, says the audio header must come before the participants header, because `meeting_participants_ctrl_interface.h` uses the `AudioType` enum without including the file that defines it.

```cpp
// Correct order
#include <meeting_service_components/meeting_audio_interface.h>      // FIRST
#include <meeting_service_components/meeting_participants_ctrl_interface.h>  // SECOND
```

With both headers present but reversed, the guide says the build fails:

```cpp
// ❌ This will cause errors!
#include <meeting_service_components/meeting_participants_ctrl_interface.h>
#include <meeting_service_components/meeting_audio_interface.h>
```

The symptoms it gives for an undefined `AudioType` are C3646 on `GetAudioJoinType` and C2059.